In the morning an organization admin uses an Admin API key to manage a workspace, and in the afternoon the same key calls the Claude Compliance API. The Activity Feed attributes the two actions differently. Managing workspaces, users, invites or API keys appears as `admin_api_key_actor`, with `admin_api_key_id`. Calling the Compliance API appears as `api_actor`, with `api_key_id`. That second type also covers Compliance Access Key calls to the Compliance API and Claude API requests sent with a customer-issued key.